A PayPal outflow of –USD 89.00 on March 18 with no matching QuickBooks deposit might be flagged as a possible missing transaction, but that flag would be wrong. The amount is a refund to a customer, which PayPal's settlement report shows as a negative, and it should match a QuickBooks credit memo instead of a deposit. Anthropic's small-business plugin gives this example under "Treating a refund as a missing settlement" in the gotchas reference of its month-end-prep skill.